PDF Tools, a plugin in the Claude marketplace, reads, renders, edits and saves files on the user's own machine, and its listing states that it does not upload them to a separate PDF service. There is a caveat: text, images or metadata that the plugin returns through MCP may be processed under the data terms of the selected host or model provider. In Claude Desktop, users choose which folders the plugin may read from or write to.